Step 1 of the diligence-issue-extraction skill, in the corporate-legal plugin of Anthropic's claude-for-legal repository, is an inventory of the virtual data room (VDR). If a VDR MCP for Box, Intralinks or Datasite is connected, Claude is told to pull the index. It then maps VDR folders to the categories of the diligence request list and notes gaps, which are request categories with no VDR content and therefore in need of a follow-up request.